Measuring a finished design with Chrome renders, and adding scroll motion without losing speed or SEO (search engine optimisation), are two of the features that one Claude marketplace listing claims. The same listing also promises real photographs, every interaction state, colour suited to the business domain, and a separate design identity for each project. The plugin described in these terms is Human Design.